**Merged a hotfix mid-session; agent says the file is unchanged. What now?**

The session had been running for a while on self-hosted Claude Managed Agents when the fix landed on our Git host.

**Answer:** Tell the agent to fetch. The repository is cloned into the sandbox when the session starts, and your server doesn't refresh that clone afterward. Commits that land later stay out of the sandbox until the agent pulls them in at your instruction, for example:

```text
Fetch the newer commits from the remote, then review the file again.
```

For any session where other people may commit while the agent works, put a fetch instruction in the prompt instead of expecting the clone to follow the remote.